An AI Bill of Material (AI-BOM) extends software composition analysis to AI components. It tracks model provenance, training dataset lineage and fine-tuning parameters. OWASP's AI-BOM extends that organization's CycloneDX ML-BOM and is available as a web tool. Anthropic's "Zero Trust for AI Agents" guide recommends integrating an AI-BOM into existing supply chain security processes, so that model components are treated with the same rigor applied to code dependencies.